Fetching a single memory version in Claude Managed Agents for Amazon Bedrock (beta) requires the store's ID and the version's ID:

```
GET /anthropic/v1/memory_stores/{memory_store_id}/memory_versions/{memory_version_id}
```

Leaving off the final ID returns a list of versions instead:

```
GET /anthropic/v1/memory_stores/{memory_store_id}/memory_versions
```

In the Amazon Bedrock Memory Stores API, the first request is Retrieve a Memory Version and the second is List Memory Versions.